**Is there a Claude plugin for researching companies I want to sell to?**

One option is Sumble, a plugin listed in the Claude marketplace on claude.com. Its tagline reads "Deep research any account's teams, tech, and people", and the listing says it lets you research any company directly from Claude. An account here means a company you are targeting. The three subjects in the tagline match what the plugin covers: how teams inside an organization are arranged, which technologies the organization uses, and who works there. The marketplace page for Sumble has an "Add to Claude" link.